**Test setup: who clicks it and what it unlocks**

**Test setup** is a Claude Console button that your organization clicks once a customer confirms that they ran the setup for their Enterprise Frontier Safeguards (EFS) bucket. For Google Cloud Storage, wait 10 minutes after the confirmation. Until the test passes, you can't select the bucket for a workspace. If the dialog box has been closed in the meantime, click **Finish setup** beside the bucket first.